Counting requests from an interceptor on your SDK client won't reveal how many model calls a Managed Agents agent made. The count includes only what your client sent to the Managed Agents API, because the calls inside the agent's loop aren't seen by that code. This is the scope of Anthropic SDK middleware for Managed Agents. The pairing has Beta status, works with all models, and is supported on Claude Platform on AWS, Claude Models on Google Cloud (Anthropic managed) and the Claude API.